**Read first, then explain how the repository works**

A question like "where does this service load its settings?" names no file, yet a sound answer depends on what several files contain. With current models such as Claude 4.6 and later or Claude Haiku 4.5, a prompt can make reading come before answering in agentic coding:

```text
Make sure to investigate and read relevant
files BEFORE answering questions about the codebase.
```

The same sample also forbids conjecture about code Claude hasn't opened and makes Claude read any specific file the user mentions before it replies. Anthropic wraps these instructions in tags named `<investigate_before_answering>`.